`releaseChannel`, the Claude Desktop managed-configuration key that chooses between the `stable` and `staggered` update channels, does not reach every device. It has no effect on Linux installs or on installs from the Microsoft Store. It is also limited for users who sign in to Claude.ai: they follow `stable` unless their organization manages Claude Desktop from the Admin Console. The key has been available since version 3.1623.0.